**Q: My Claude Code runner pods never start. The wait init container times out because `169.254.169.254` keeps answering. Can I just delete that check?**

Only after two checks. For runners behind the self-hosted Agent Proxy (public beta), the `wait-for-egress-rule` init container waits for outside addresses to be blocked, and it fails after 60 seconds, which stops the runner from starting. This is the test involved:

```bash
! connects 169.254.169.254 80
```

Your cloud's metadata control can leave that address answering. In that case, first confirm that no credentials or token come back from it. Next, confirm that the node's user data doesn't contain a secret. Once both are confirmed, remove that address's test from the init container and keep the other tests.